A homebrewing recipe assistant has a hand-written wrapper that adds "run this in the US" to each outgoing Claude call. New scripts keep skipping the wrapper, and their calls go out without the instruction.

The Messages API gives two ways to set inference geo, the data residency setting for where model inference runs. The first is what the wrapper does: add `inference_geo` to an individual `POST /v1/messages` call, which works on Claude 4.6 and later models. The second is the workspace setting `default_inference_geo`, the fallback used whenever a request omits the parameter.

With `default_inference_geo` set to `"us"`, the scripts that skip the wrapper get US inference too. The default can be changed in the Claude Console or through the Admin API, and it must be one of the workspace's allowed geos. Any single request can still override it with another allowed geo.